A QA engineer has a failing test suite that will take several rounds of fixes. She knows exactly what finished means, and she wants Claude Code to keep iterating without running indefinitely.

This calls for a goal-based loop, which uses the `/goal` command in Claude Code. She triggers it with a manual prompt in real time, and it stops when the goal is achieved or when a maximum number of turns is reached. The Claude Code team says it is best for tasks with verifiable exit criteria, and a count of passing tests is one.

The team's reasoning is that a single turn is sometimes not enough for complex tasks and that agents do better when they can iterate. To manage usage, she sets specific completion criteria and an explicit turn cap in the prompt, such as "stop after 5 tries."